**I've got a redirect URI change in review on our Linked billing app. When do the test-user restriction and the $50 cap rule actually lift?**

Only on approval. If Anthropic approves the change, the app is live again: any eligible customer can link, the **Test users** list is hidden in the Claude Console, and the testing cap rules (a required monthly spend cap of $50 USD or less) end.

A rejection lifts nothing. The status becomes **Not approved**, new connections are still limited to test users, and the testing cap rules continue. In that case you'd contact Anthropic support to ask for another review. Linked billing is a feature of Claude Platform OAuth, which is in beta.